A team is moving its multiplayer trivia bot to asynchronous Python so that it can serve many chat rooms at once. The bot's scoring functions were written as regular functions for the synchronous client, and the developer needs to know what changes in them.

Those functions are tools for the tool runner, the beta helper in the Anthropic Python SDK that runs tools when Claude calls them. With the synchronous client, a tool is marked with `@beta_tool`. With the async client, two edits apply: the decorator becomes `@beta_async_tool`, and the function is declared with `async def`.

```python
@beta_async_tool
async def calculate_sum(a: int, b: int) -> str:
    """Add two numbers together.

    Args:
        a: First number
        b: Second number
    """
    return str(a + b)
```

The developer makes both edits on each scoring function that the async version of the bot passes to the runner.